**The `bedrock` module: the Rust path to Claude Opus 5.6 on Amazon Bedrock**

`bedrock` is a module in `anthropic::platforms` of the Claude API Rust SDK, and it is the one required for models available on `bedrock-runtime` only. Claude Opus 5.6 is such a model, so its Bedrock client comes from `bedrock`, while `bedrock_mantle` is the wrong choice for it. The module's setup is shown in the crate's `src/platforms/bedrock/mod.rs`. Start from its `Client::from_env()` or `ClientBuilder::from_env()` to find default AWS credentials.